Priya, a backend developer, moved her Claude Code setup from the direct Claude API to her company's AWS billing. She wondered whether she needed a new set of model names, and she noticed that typing `opus` did not give her the model that had just been released.

Her setup uses Claude Platform on AWS, the Anthropic-operated Claude API with AWS authentication, IAM access control and AWS Marketplace billing. It accepts the same model IDs as the direct Claude API, so an ID such as `claude-opus-4-8` needs no translation.

Short names behave differently. In Claude Code, an alias like `opus` resolves to Claude Code's built-in default for Claude Platform on AWS, and that default can lag the newest release. To control the version, Priya pins an ID explicitly:

```bash
export ANTHROPIC_DEFAULT_OPUS_MODEL=claude-opus-4-8
```